**A Claude Approvals check that fails despite approvals**

A pull request can have all the approvals it needs and still fail the **Claude Approvals** check when a classifier, such as `claude/code_review`, gave no answer. This happens when the classifier comparison sits in the `if` key of the rule itself in `.claude/approvals.yml`, not in the `if` of an override. No approver can make up for the missing answer. The exception is a condition with several parts, joined by `AND` or `OR`, where a different part already settles the result without that comparison.